**`mcpdo elicitation/respond`**

`mcpdo elicitation/respond` answers a parked elicitation, which is a mid-call question from an MCP server that the daemon is holding open. The command belongs to `mcpdo`, the experimental client in `@modelcontextprotocol/inspector`. It takes the `elicitationId` and one kind of answer. Form fields go in as `key:=value` or JSON. A URL-mode elicitation is never accepted automatically.

```bash
mcpdo elicitation/respond <elicitationId> approved:=true   # form fields as key:=value or JSON
mcpdo elicitation/respond <elicitationId> --done           # URL mode: I finished
mcpdo elicitation/respond <elicitationId> --decline        # form mode only
mcpdo elicitation/respond <elicitationId> --cancel         # either mode
```